**`MAX_SUBAGENT_TURNS`: the bound on a subagent's loop**

`MAX_SUBAGENT_TURNS` limits how many requests one subagent, a nested agent loop for a single subtask, can make in Anthropic's Python orchestration mode example for the Claude API. The normal exit comes earlier: a `report_findings` call ends the loop, and its input becomes the return value as indented JSON. Exhausting the range returns a fixed message.

```python
for _ in range(MAX_SUBAGENT_TURNS):
    ...
    report = json.dumps(block.input, indent=2)
    ...
    if report is not None:
        return report
    ...
return "(subagent hit the turn limit before finishing)"
```